Hoping to win free months of the Max plan, a cooking blogger on Claude Pro in New Zealand had been telling readers simply to go and sign up for Claude and mention his name. That approach earned him nothing in the Claude 4 Invite Contest, because entries came from sign-ups made through a participant's unique referral link. The link was in the in-app banner in the bottom left corner of Claude, on desktop or mobile. Once he had it, he could send it to friends and family, and posting it on social media was allowed too. Every unique new user who signed up through the link and sent at least one message to Claude gave him one entry. The contest was open to Free, Pro and Max users aged 18 or older in eligible locations.